An IT administrator gets a chat from a designer who can't connect her phone to the Claude Code session on her computer. The screen says only "Remote Control isn't enabled for this account", and the administrator would rather not guess at causes one by one.

Claude Code has a diagnostic for this. Remote Control, which links claude.ai/code or the Claude mobile app to a locally running session, depends on eligibility checks for the signed-in account, and the error reports that availability came back off. To see which individual eligibility check failed, the designer runs:

```bash
claude doctor
```

The administrator can then work from the named check. The most common cause of this message is outdated cached entitlements after a plan change, which `claude auth logout` followed by `claude auth login` refreshes.